**Q: I've been reviewing my own changes in Claude Code for a long time. What does the CodeRabbit plugin claim to add on top of that?**

The plugin's listing in the Claude marketplace says that CodeRabbit provides external validation of your code. According to that listing, the validation relies on a specialized AI architecture together with 40+ integrated static analyzers, which are tools that inspect code without running it. The listing presents the result as "a different perspective" on your changes and names four kinds of problems that it catches: bugs, security vulnerabilities, logic errors and edge cases. These descriptions are the listing's own claims about the plugin.